**Q: I have no lawyer at all. Does the ai-governance-legal setup tell me where to find one?**

It does, if you pick "non-lawyer without regular attorney access" in the cold-start interview of this plugin from Anthropic's claude-for-legal repository. The interview calls your professional regulator's referral service the fastest starting point. That means the state bar in the US, the SRA or Bar Standards Board in England & Wales, the Law Society in Scotland, Northern Ireland, Ireland, Canada or Australia, or your jurisdiction's equivalent. It notes that many offer free or low-cost initial consultations. Small businesses are also pointed to local law school clinics and SCORE mentors, and individuals to legal aid organizations, which cover many practice areas.